# Search list: finding leftovers of the Claude telemetry destinations beta

Telemetry destinations tell the Claude API where to send OpenTelemetry spans. Code and queries written during the beta can be located with four searches.

## Search 1: the header

```bash
grep -rn "telemetry-destinations-2026-08-11" .
```

A request with `anthropic-beta: telemetry-destinations-2026-08-11` still works and is answered with the beta's field names. SDK and CLI versions released during the beta send this header themselves, so check dependency versions as well. Removing the header switches the response to the new names.

## Search 2: health and delete fields

```bash
grep -rnE "last_error|last_success_at|delivery_health" .
```

Without the header, `delivery_health.last_error`, `delivery_health.last_success_at` and `delivery_health.last_error_at` are found one level deeper, as `delivery_health.traces.last_error`, `delivery_health.traces.last_success_at` and `delivery_health.traces.last_error_at`. Review delete calls by hand: the `id` in a delete response is now `telemetry_destination_id`.

## Search 3: calls under `beta`

Find SDK calls and CLI commands that reach telemetry destinations through `beta`. Upgrade the SDK or CLI and move those calls out of `beta`. Staying under `beta` doesn't preserve the old names after an upgrade. The methods still exist in upgraded versions, but they send no header and so return only the new names. In the Python SDK, the non-beta create method is `client.organization.telemetry_destinations.create`.

## Search 4: saved queries

This search runs in your observability platform, not in the repository. Look for queries that take a compaction's model or token usage from `anthropic.compaction` spans. Rewrite them to read the `anthropic.model_request` spans under each compaction span.